Finding out where a forecast missed, and which model assumptions management never backed up on the call, means comparing a valuation model with both the earnings release and the call transcript. That cross-referencing is a task for Claude Cowork. The user attaches the folder holding the model, and Claude reads it, sets it against the two earnings documents, and returns the forecast gaps along with the unsupported assumptions.